Priya's logistics company has set up a Microsoft Foundry resource, and her first job is a small script that sends Claude a question. She has the resource's name but doesn't know which web address to call.

The Claude Messages API, which takes a list of input messages and generates the next one, is reached on Microsoft Foundry with a POST request to this URL:

```
https://$ANTHROPIC_FOUNDRY_RESOURCE.services.ai.azure.com/anthropic/v1/messages
```

Two parts matter. `$ANTHROPIC_FOUNDRY_RESOURCE` stands for her Foundry resource, and it becomes the subdomain in front of `services.ai.azure.com`. After the host comes the path `/anthropic/v1/messages`, so the usual `/v1/messages` is preceded by `/anthropic`. Priya exports the variable in her shell, points curl at that address and passes the JSON body with `-d`.